**`io.modelcontextprotocol/clientInfo` in MCP**

`"io.modelcontextprotocol/clientInfo"` is a request `_meta` key in the Model Context Protocol (MCP) 2026-07-28 that identifies the client software making the request. Clients SHOULD include it on every request unless specifically configured not to. The value is an `Implementation` object, which requires `name` and `version`; its other fields are optional.

```json
"io.modelcontextprotocol/clientInfo": {
  "name": "ExampleClient",
  "version": "1.0.0"
}
```

The client reports this value itself and the protocol does not verify it. It is intended for display, logging and debugging. Servers SHOULD NOT use it to change their behavior and SHOULD NOT rely on it for security decisions.